**`OTEL_LOGRECORD_ATTRIBUTE_COUNT_LIMIT` and tool decisions**

`OTEL_LOGRECORD_ATTRIBUTE_COUNT_LIMIT` is an OpenTelemetry SDK setting. If you lower it below the number of attributes on a Claude Code `tool_decision` event, the SDK drops the attributes Claude Code set last. These go before any other, in this order, skipping any the event doesn't carry:

1. `parent_agent_id`
2. `agent_id`
3. `request_id`
4. `permission_mode`
5. `classifier_category`
6. `classifier_verdict`

Items 4 through 6 drop in this order on v2.1.302 or later. Items 1 through 3 require v2.1.310 or later.